**Q: I remember Claude Desktop treating every model behind an LLM gateway as 200K tokens on the normal picker entry. Is that still true?**

That holds only on Claude Desktop versions earlier than 2.19675.0, where a session assumes 200K tokens on the standard model picker entry for every model.

From version 2.19675.0, the assumed context window on the standard entry depends on the model ID:

- **1M tokens** for a model that the session recognizes as having a native 1M context window.
- **200K tokens** for any other model ID without `behavesAs`, including an ID the session doesn't recognize.

`behavesAs` is a setting on an `inferenceModels` entry that maps an unrecognized model ID to a Claude model, and entries that set it fall outside the 200K rule above. These sizes are assumptions, since a session can't read the real window from the provider through a gateway.